`ask`, as the `evaluated_permission` value of a custom tool call in Claude Managed Agents (beta), means the call needs your decision. Your application first sends a `user.tool_confirmation` event that approves or denies it, and it runs the tool only after an approval. This Python SDK example approves a call by passing the call's event ID as `tool_use_id`:

```python
client.beta.sessions.events.send(
    "sesn_011CZkZAtmR3yMPDzynEDxu7",
    events=[
        {
            "type": "user.tool_confirmation",
            "tool_use_id": "sevt_011CZkZbMpR8aS3Wtv5Yq2Ln",
            "result": "allow",
        },
    ],
)
```